The run sheet of the payroll-prep skill, in Anthropic's Small Business plugin, is the payroll summary an owner reviews before approval, and it follows one design principle. The owner is checking two things, in a fixed order: first, whether anyone's line looks wrong, and second, whether the business can afford the total. Every item on the sheet has to serve one of those two checks. The skill's format reference calls anything else "clutter that makes the skim less careful."